To run cleanup only when Claude Code is launched as `claude -p --maintenance`, and dependency installation only when it is launched as `claude --init-only` or `claude -p --init`, give the two hooks different matchers, the values that decide whether a hook handler runs for an event. The cleanup hook takes `"matcher": "maintenance"` and the installation hook takes `"matcher": "init"`. This works because, for the `Setup` event, the matcher value corresponds to the command-line flag that triggered the hook.